**Why old Claude Code policy lingers after an admin clears it**

A developer may still see the organization's earlier `model` value, or other old policy, after an admin empties the server-managed settings so that endpoint-managed (device-deployed) settings take over. Two things explain it. Each machine keeps its cached copy until a fetch succeeds, and startup-only keys, `model` among them, persist until the developer restarts Claude Code. The command that reports the active managed source in a Claude Code session is `/status`.